A missing value can pass for good news. When an AI skill receives an empty, zero, truncated or untracked field and concludes something about the business rather than about the data, its answer conceals the very problem it should expose, and nothing prompts a second look. Anthropic's Small Business plugin, a set of 44 skills in the knowledge-work-plugins GitHub repository, names this as the most common source of confident wrong answers from its skills. The guidance is titled "Absent is not zero" and lives at `small-business/shared/absent-is-not-zero.md`.